Yusuf reviews scripts for his studio before anyone installs them. A tool that previews deletions makes him ask whether the preview step itself could misfire on a strangely named file or look in the wrong place.

An independent review of the Blast Radius mod for Claude Code, done before release, found two such problems in its measuring step, and both were fixed. First, a file matched by a glob and named like a `find` action, for example `-delete`, could be read as an action while measuring. Relative paths now go to `find` with `./` in front. Second, a `cd` earlier on the command line was ignored, so the wrong folder was measured; the mod now follows `cd` and `git -C`.

Among the smaller fixes, sizes now come from `du -k`, which works on macOS as well as Linux.